# Questions and answers on the TestDino plugin's audit skill

The `testdino-audit` skill instructs Claude on auditing Playwright automated test code with tools from the TestDino MCP server, the service that connects AI coding agents to TestDino test data.

**What sequence does an audit follow?**
The skill's preferred flow runs in five steps. Claude calls `health` if `projectId` is not known, fetches the audit context, reviews the local Playwright target and writes up findings, submits the completed report, and can then browse or retrieve audits submitted previously.

**Where do the findings go before submission?**
They are written to a markdown file on the local side. `TEST-AUDIT.md` is the example name that the skill gives. The review behind those findings comes after the context fetch and draws on the context that was returned.

**How can a team see its past audits?**
With the current tools, `get_audit_report` handles this through `action: "list"` or `action: "get"`. The legacy `test_audit` tool accepts the same two actions, `list` and `get`.

**Does asking Claude to "audit this code" start the flow?**
Under the skill's rules it should not. A generic request for a review or an audit is to be handled as a normal review in chat, without the TestDino audit flow.

**What if the user mentions TestDino but the code is not Playwright code?**
The skill directs Claude to say that the TestDino audit flow is for Playwright automated tests and to offer an ordinary review as the alternative.